A surf instructor named Tomás films short clips of his lessons and takes photo sets at the beach. His Instagram plan for the week mixes a short video, a single photo, a swipeable set of pictures and a story, and he wants to know whether one tool connected to Claude can post all four kinds.

Windsor.ai for Social Media, a plugin in the Claude marketplace, covers that mix according to its listing. The listing says that it publishes Reels, image, carousel and story posts to Instagram. For Tomás, the lesson clip would go out as a Reel, the lone photo as an image post, the picture set as a carousel, and the last item as a story post.

The plugin publishes from Claude through Windsor.ai, and it is meant for organic social media, meaning unpaid posts.